Context-dependent vulnerabilities fall outside what static analysis and dependency scanning are built to catch, so a model-driven scan can be added while those deterministic checks keep running in CI. The scan ships nothing on its own; its fixes go through PR review and branch protection. Admins control repository connections, scan seats and spending centrally, and because each finding has a validation result and confidence rating and each dismissal has a reason, the history records what was found, fixed or knowingly accepted. Anthropic's AI-native SDLC playbook of August 2026 describes Claude Security's governance this way.